Claude Fable 5 (`claude-fable-5`) launched on June 9, 2026 as Anthropic's most capable model open to all customers. Claude Mythos 5 (`claude-mythos-5`) launched alongside it for Project Glasswing participants. The two models share three specifications: a 1M token context window by default, a maximum output of 128k tokens, and adaptive thinking that is always on.